**The customize skill in the Commercial Counsel plugin**

Anthropic's claude-for-legal GitHub repository includes a plugin for in-house commercial contracts work, called commercial-legal or Commercial Counsel. The plugin is built around a practice profile, a record of how a team handles contracts, which a conversational cold-start interview writes on first use. The `customize` skill exists for later adjustments. Invoked as `/commercial-legal:customize`, it lets a user alter a single item in that profile without repeating the whole interview and without editing YAML by hand. Its argument is either the name of a profile section or a description of the desired change.

The skill is intended for requests phrased as "change my [thing]", "update my profile", "edit my playbook", "tune my config", or simply "customize".

Its first instruction to Claude is to read two files:

```
~/.claude/plugins/config/claude-for-legal/commercial-legal/CLAUDE.md
~/.claude/plugins/config/claude-for-legal/company-profile.md
```

The first is the plugin's own config, and the second is a company profile shared with other plugins. When the plugin config is missing, or when it still holds `[PLACEHOLDER]` values, Claude is to send the user to `/commercial-legal:cold-start-interview`, since customize adjusts only a profile that already exists.

With a completed profile in hand, the skill has Claude display a map of what can be changed. Each entry carries a one-line summary of its current value, and the entries fall into nine groups: Company / who you are, Risk posture, People, Playbook positions, NDA triage preferences, Review preferences, House style, Workflow, and Integrations. Claude then asks the user to pick a section or describe the change in their own words.